**A cloud session says it can't open my file. How can I tell what went wrong?**

*I'm pretty new to Claude Code on the web. I got a file card instead of the file, and I don't know whether it was deleted or I'm just blocked from it.*

Read the text on the card, because it distinguishes those two cases. The Claude Code 2.1.281 release notes (September 23, 2026) reported that Claude Code on the web improved the file card shown when a cloud session can't open a file. The card began saying whether the file no longer exists or the session's permission settings block reading it.

If it says the file no longer exists, the file is gone. If it mentions permission settings, look at that session's permissions.